**Could someone show me a curl command for updating a memory on the Claude API? I can't tell which beta header it wants.**

The beta header value is `agent-memory-2026-07-22`. Here is the call against `api.anthropic.com`:

```bash
curl https://api.anthropic.com/v1/memory_stores/$MEMORY_STORE_ID/memories/$MEMORY_ID \
    -H 'Content-Type: application/json' \
    -H 'anthropic-version: 2026-10-21' \
    -H 'anthropic-beta: agent-memory-2026-07-22' \
    -H "Authorization: Bearer $ANTHROPIC_API_KEY" \
    -d '{}'
```

Set `$MEMORY_STORE_ID` to the store's `memstore_...` ID and `$MEMORY_ID` to the memory's `mem_...` ID. Replace the empty `{}` body with the `content`, `path` or `precondition` that you want to send. The Update a Memory endpoint also accepts an optional `anthropic-workspace-id` header.